**Q:** Who does what when shutting Claude out of unapproved Slack channels? Can my API script handle it all?

**A:** No. An organization owner handles three of the four steps, and the procedure runs once. It turns Claude off in channels that are in use, so enable approved channels first.

1. The owner turns off Claude Tag read-only mode, if it's on.
2. The owner turns off the default, **Enable Claude Tag in Slack**, in claude.ai.
3. The owner turns read-only mode on to stop people from turning Claude on by hand. API requests still work.
4. You audit every channel and workspace, clearing `enabled` on each workspace and unapproved channel that stores `true`.

Step 4 uses the Claude Tag API (beta, Claude Enterprise only). Group direct messages lose Claude too, and approved channels shared across an Enterprise Grid might.